The `offline_access` scope, when included in a sign-in with Claude (Beta Service), creates a sign-in connection between the person and your app. A revocation request ends that connection, along with every access and refresh token under it, when `token` is the connection's newest refresh token or the access token issued with that refresh token. Age matters: a token that predates the person's most recent sign-in with `offline_access` leaves the connection in place.